The Supabase connector for Claude lists six branch tools: `create_branch`, `list_branches`, `delete_branch`, `merge_branch`, `reset_branch` and `rebase_branch`. They correspond to one of the capabilities named in the connector's Claude marketplace listing, which is managing the development branches of a Supabase project through natural language commands.